To obtain the token of an MCP tunnel managed with Terraform, go to the Console or call the API. Terraform holds no copy of it. The reason is the schema of the Anthropic Terraform provider: the tunnel's token is left out of the attributes of `anthropic_beta_tunnel`, the resource for tunnels that connect Anthropic to MCP servers in private networks.